**New chats work after my patch, so why do old ones still fail?**

*My app used to rewrite earlier messages before each Claude API call, which caused "The block is bound to a different conversation" errors. I made it stop. Fresh chats are fine, but saved ones still return 400.*

Keeping history append-only, meaning you add messages without changing earlier ones, stops new conversations from failing. It doesn't repair a conversation whose history still contains the edit, and resending that history fails the same way. Each saved chat needs a recovery step. Either send the `thinking-binding-controls-2026-08-01` beta header with `thinking.block_binding.prefix_mismatch_behavior` set to `"drop_block"` on the retry and every later request in that conversation, or strip the named block and every later `thinking` and `redacted_thinking` block for good. On Claude Sonnet 5.5 and Claude Haiku 5.5, `block_binding` requires `thinking: {"type": "adaptive"}`.